**Q: I installed Claude Code and a teammate has features I can't find. Same tool, so why the difference? He signs in with his Claude account and I go through our cloud provider.**

The difference comes from how each of you authenticates. In Claude Code, the authentication method determines which features you can reach, so two people running the same CLI can have different feature sets.

The CLI itself runs on every provider:

- Claude subscription
- Anthropic Console
- Amazon Bedrock
- Claude Platform on AWS
- Google Cloud (Anthropic managed)
- Google Cloud (Google managed)
- Microsoft Foundry

What changes is the set of features around it. Some, such as Remote Control and cloud sessions, need a claude.ai sign-in. Others, such as web search and fast mode, depend on a server-side capability that not every provider exposes.